The Ideals plugin for Claude, which runs an Ideals data room through conversation, lists two question tools and two activity log tools in the Claude marketplace:

```
ask_question
answer_question
get_activity_logs
export_activity_logs
```

The first pair is named for asking and answering a question. The second pair is named for getting activity logs and exporting them, and the plugin's listing names tracking project activity among its uses.